The capability zone of Working Memory, as Claude Academy's AI Capabilities and Limitations course defines it, is the range of situations where an AI model's fixed-size context window serves a task well. The context window is the workspace holding everything the model can attend to. Three conditions mark the zone: the material fits comfortably in the window, the session is current, and the user is supplying relevant context.